The head of a marketing department sees several heavily used skills in the company's usage report with no readable name. She suspects they are things her copywriters built for themselves and asks the analytics engineer to fix the blank labels.

Those blanks are intended. In Get Skill Usage (`/v1/organizations/analytics/skills`, Claude Enterprise, API key with `read:analytics`), `skill_display_name` is null for a member's own skill, whether private or from a personal plugin. The names of such skills are not disclosed to analytics-key holders.

One exception applies. If the skill's owner used it from Claude Code or Cowork during the requested period, the field shows the name that client reported at the time. A writer's private skill used only in claude.ai chat therefore stays unnamed, while one its owner ran in Cowork within that period shows a name.